# Threat model: values that can mislead an Inference hooks rule

An AI security server for Inference hooks (Claude Enterprise only) returns allow or deny verdicts on frames that Anthropic sends. This table lists fields from tool call frames and from file frames (file checks, in beta) that a rule might trust too much.

| Tempting assumption | What the field really says | Response |
| --- | --- | --- |
| The tool is named `crm_search`, so it is our CRM. | A different tool can share the name and the `tool_info.type`. | Never allow on those alone. |
| `"third_party"` means approved. | The tool is on a server Anthropic knows of, such as a connector or MCP server. No vetting is implied. | Examine `origin`. |
| `origin` matches, so the address is proven. | Only `verified_origin` of `true`, meaning Anthropic connects to the server itself, confirms it. `false` means unconfirmed and nothing else. | Require both fields. |
| No `origin`, no risk. | Only some third-party tools have it, and absence means unknown. When present it can be private or local, including `localhost`. | Don't treat absence as safe. |
| `file.media_type` was detected. | It is read from the bytes where possible, else taken from the caller's claim, else `application/octet-stream`. | Regard it as best effort. |
| `file.size_bytes` was measured. | It can be caller-reported, and is `null` when Anthropic doesn't know the size at send time. | Plan for `null`. |
| `file.file_name` is the full name. | It comes from the caller or the upload route, and long names can be cut, usually keeping the extension. | Ignore the characters just before the extension. |

For tool calls, one control avoids labels altogether: scan everything in `input` for sensitive content. Names, `input` fields and `tool_info` values can differ across Claude products and conversations and can change over time, but a full scan works under any labeling.